**Budget check for a staff organization created in the Verification Portal**

*Finance question from a platform company. We resell Claude and plan to create a separate employee organization in the Verification Portal so our team can use Enterprise Frontier Safeguards. Does anything need funding before launch day?*

Yes. An internal organization (the separate organization for your staff's use of Claude) that you create in the portal needs its own credits or a contract. Without one of the two, it can't send requests. Plan that purchase or contract alongside the setup of Enterprise Frontier Safeguards (EFS), which is in beta. Also keep in mind that creating the organization links it to the organization that carries your customers' traffic, and that link can't be undone.